**Reviewing a request to set up telemetry export on Claude Platform on AWS**

An engineer who works in a single workspace asks for permission to create and edit telemetry destinations. The question for the reviewer is whether that person can be trusted with telemetry from the whole organization, since a destination can export from every workspace and every region. If the answer is no, the engineer's IAM policy should leave out the two actions that allow creating and editing: `CreateAccountTelemetryDestination` and `UpdateAccountTelemetryDestination`.